The value `401` needs to be read together with its timing when it appears as `status` in the `mcp-proxy` log of a Claude Enterprise MCP tunnel. Logged before the member signed in to the connector, it is normal. The tool call itself is judged differently: only `200` or `202` shows a working tunnel, and any other status for that call means you should find where the request failed.